Slash command responses, messages with buttons or forms, handling of user interactions and interactive chatbots share one answer in the Zoom Team Chat decision table. That table appears in `build-zoom-team-chat-app`, a skill of the Zoom plugin in Anthropic's knowledge-work-plugins GitHub repository, which helps developers pick between Zoom's user-level and bot-level APIs. For each of these four needs, its recommendation is the bot-level Chatbot API.